**Where the candidates come from: step 8 of the supplier loop**

Claude for Manufacturing, a reference plugin in Anthropic's claude-plugins-official repository, includes a skill called `supplier-quote-request`. Its file `reference/supplier-loop.md` covers steps 8 to 10, the stretch between a released request-for-quote (RFQ) package and the bids that come back. Three questions define that stretch: who gets asked, what each supplier is sent, and who has not answered. The skill is written to draft, track and compare. Every email is sent by the buyer and every decision is the buyer's, so the skill never sends, never awards, and never concludes that a silent supplier has dropped out.

The list of suppliers to ask is assembled from three places. The first is the `### Approved suppliers` table inside `## Plant context`, which the `onboarding` skill captures with the columns Commodity | Approved | Notes. The second is the vendor records in the ERP, meaning NetSuite, Infor M3 or the vendor export, which supply names, contacts and any vendor whose category fits the commodity. The third is the incumbent, the supplier on the current purchase orders, included for comparison.

Using the approved table requires matching the part or process to a commodity row. Claude is instructed to state which row it matched and why, and to ask the buyer when two rows could apply instead of choosing one.

The table and the ERP can disagree in either direction. An ERP holds vendors but does not record which are approved for what, so a vendor found there and absent from the approved table is listed as *not confirmed approved*. An approved ID with no vendor record is listed as *approved in Plant context, not found in vendor records*, because a name or contact may be missing and the buyer needs to know that before drafting to it.